**The site I need is easiest to identify by its IPv6 address. Will brackets make it valid in a Claude Managed Agents `web_fetch` allowlist?**

Brackets won't help. The `allowed_domains` and `blocked_domains` lists on the `web_search` and `web_fetch` tools refuse IP addresses in every form: IPv4, IPv6, bracketed notation, and numeric shorthand like `127.1`. Enter the site's domain name instead.

The API answers with a 400 `invalid_request_error` that points to the offending entry by list name and zero-based position. With an address as the first item of the allowlist, the message reads:

```
allowed_domains.0: IP addresses are not supported; provide a plain hostname like "example.com"
```

Position `0` is the first entry, so a position of `2` would identify the third domain in the list.